Before a repository's Claude settings can be compared with what a Slack channel holds, the sync has to locate that channel, and it has to set up the channel if it turns out to be missing. An empty list from the channel lookup means that the channel needs setup to get an ID, although in a Slack Enterprise Grid it should first be sought under the Grid's ID. The lookup runs on identifiers such as workspace `T01ABCD2EFG` and channel `C05HJKL6MNP`. For the beta, Claude Enterprise-only Claude Tag API, key the configuration by these Slack IDs.